An editor's spell-check-like warning is not the issue when a new hire on a ferry-booking chatbot flags an apparent typo: a stray underscore after the word "system" in the agent setup. She offers to delete it everywhere.

The underscore belongs there. In Ruby code for Claude Managed Agents, the system prompt parameter is written `system_:`. Ruby already has a method named `Kernel#system`, and the Anthropic Ruby SDK adds the trailing underscore so that it does not shadow that method. The same spelling is used when creating an agent and when updating one:

```ruby
updated_agent = client.beta.agents.update(
  agent.id,
  version: agent.version,
  system_: "You help passengers choose ferry crossings."
)
puts "New version: #{updated_agent.version}"
```

The variable `agent` holds the result of an earlier `client.beta.agents.create`. The SDK treats `send_(` the same way, to avoid shadowing `Kernel#send`.